To learn how many input tokens a planned Claude API request holds, one call is enough. Take the `model` and `messages` values intended for the real request and hand those same values to the counting call, which in Python is `client.messages.count_tokens()`:

```python
# messages is the request you plan to send
count = client.messages.count_tokens(model="claude-opus-5-5", messages=messages)
print(count.input_tokens)
```

Here the request is measured for Claude Opus 5.5 (`claude-opus-5-5`), the model that would go on to answer it.